An analyst at a venture fund is tracking whether companies that sell AI-built software see their sales move after switching to a newer model. She needs a case with a named model and a stated number.

Anthropic's case study on Vibecode supplies both. Vibecode is a platform where people design, build, and publish apps from their phone through conversation with Claude. The case study states that since adopting Claude Opus 4.5 as the default model, Vibecode grew its business 3x to 10M in annualized revenue.

In her notes, the analyst should record the model as Opus 4.5, the growth multiple as 3x, and the level reached as 10M in annualized revenue, attributing all three to the case study. It also reports that users who would never have considered building software are now creating production-ready mobile apps.